hook-development is a skill in Anthropic's plugin-dev toolkit, meant for creating event-driven automation, validating operations or enforcing policies in a Claude Code plugin. It covers two kinds of hooks: prompt-based hooks with LLM decision-making, which it recommends, and command hooks for deterministic validation. The skill also explains hook output formats and JSON schemas, security best practices and input validation, and the use of `${CLAUDE_PLUGIN_ROOT}` for portable paths.